An admin acts on the setup steps for a vendor MCP (Tier 1) or community MCP (Tier 2) system, so those steps belong in Claude's reply. The same placement holds for a requested field mapping onto the dataset's own column names, its transforms and test results, even when the reply also leads with a recommendation. Set-up, build, file-mapping, test, registration and verification requests, and questions about one system, likewise get a full answer in the reply. Only plan or "how do we connect" requests use the short decision-first layout defined in the `custom-connector` skill of the Claude for Manufacturing plugin.